A freelancer inherits an old chatbot whose standing instructions are glued to the top of one long prompt string. She is moving it to Claude's Messages API and cannot tell where those instructions go.

Those instructions are the system prompt, and the two APIs place it differently, according to a reference answer in the July 2024 Claude Cookbook guide "Retrieval augmented generation". The Text Completions API keeps the system prompt in the prompt text, before the first `\n\nHuman:` turn:

```
"You answer questions for a garden center.\n\nHuman: When should I plant tulips?\n\nAssistant:"
```

The Messages API takes the system prompt in the `system` parameter of the request. For her migration, she removes the text that precedes the first `\n\nHuman:` and passes it as the value of `system`.